In EUDR compliance, a Claude marketplace plugin built around the EU Deforestation Regulation, a supplier request is among the actions that do more than read. The plugin's listing says that making such a request creates a link, and that the link lets its holder submit data. The same plugin also finds missing Article 9 information per supplier.